To spot failed lookups, an aquarium-supply store's chatbot searches tool output for words like "failed". It also treats the output as one string, which will break once the stock server returns product photos.

The store uses the MCP connector (beta), the Claude Messages API feature for calling tools on remote Model Context Protocol servers. Tool output arrives in an `mcp_tool_result` block with structured fields for both problems:

```json
{
  "type": "mcp_tool_result",
  "tool_use_id": "mcptoolu_014Q35RayjACSWkSj4X2yov1",
  "is_error": false,
  "content": [{ "type": "text", "text": "Hello" }]
}
```

`is_error` is a flag, `false` in this successful call, so the chatbot can read it in place of keyword matching. `content` is an array of `text` blocks, joined by `image` blocks when getting images from tools. Images need `mcp-client-2026-11-21` as the only MCP beta header, the API leaves some out, and only trusted servers should be connected.